Raj maintains an ordering agent wired directly to live systems, with no test environment at all. He asks whether the restructuring could go ahead anyway, on judgment alone.

The Baseline step of Anthropic's single-agent-loop-kit says no. It names two blockers. If the system cannot be run on a test request outside production, there is nothing safe to score against. If nobody can say what a correct outcome is for the common requests, there is nothing to grade.

Raj has hit the first. In either case the skill tells Claude to say so plainly, write it at the top of `PLAN.md` as what blocks the plan, leave the audit as a reading of the code, and make no change. The step gives its reason in one line: "A change without a score is an opinion."